**Local history arrived, but the web conversations didn't**

Mei, a market researcher, restarted Claude Desktop twice, expecting her claude.ai conversations to appear beside the older desktop chats that had shown up on their own. They never did.

Her company runs Claude Desktop on third-party (3P), which uses the organization's own inference provider. Its automatic copy handles only sessions that the app stored on this computer under an earlier third-party configuration. Her claude.ai conversations and projects need the import wizard, and so do any local sessions that the automatic copy left out.

The wizard opens from the **Import…** button in **Settings > Import & export**. It is off by default until an administrator sets `enabled` to `true` under `claudeAiImport`. If the administrator also sets `allowedOrganizationUuids`, Mei can import only by signing in to a listed claude.ai organization, and importing earlier local sessions through the wizard is turned off.